**Rust here. What's the MCP crate, and how do I attach auth headers? A PHP colleague has the same question.**

For wrapping an MCP server as custom tools in Claude Managed Agents (beta), each language pairs an MCP SDK with a transport option that sends credentials to the server:

| Language | MCP SDK | Credential option |
| --- | --- | --- |
| Rust | `cargo add rmcp --features client,transport-streamable-http-client-reqwest` | `.custom_headers()` |
| PHP | `composer require mcp/sdk` | `headers` |
| Ruby | `bundle add mcp faraday event_stream_parser` | `headers` |
| Java | `com.anthropic:anthropic-java-mcp` | `.customizeRequest()` |
| C# | `dotnet add package ModelContextProtocol` | `AdditionalHeaders` |

Install the MCP SDK alongside the Anthropic SDK. These five languages don't have `EnvironmentWorker`, the prebuilt worker that serves tools from a self-hosted sandbox. It ships only in the Python, TypeScript and Go SDKs.